**Model ID entries in Claude Code's `availableModels`**

A model ID entry in `availableModels`, the Claude Code list of selectable models, permits more than the version it names. By default it also permits later versions that extend the ID, so this list allows Opus 5.5 along with Opus 5:

```json
{
  "availableModels": ["claude-opus-5"]
}
```

To block one of those later versions, use `deniedModels`. To make each model ID entry permit only the version it names, use `availableModelsMatch`. Both of those keys work only in managed settings and require Claude Code v2.1.283 or later.